**Shape of the `auth` object for a grant credential**

The `auth` object of a workload authorization grant credential (beta, self-hosted Claude Managed Agents) tells the server which MCP server the vault credential covers and what access to ask for:

```json
{
  "type": "wag",
  "mcp_server_url": "https://mcp.example.com/tickets",
  "scope": "tickets:read"
}
```

`type` is `wag`, `mcp_server_url` names the MCP server, and `scope` holds a space-separated list. When `scope` is left out, the authorization server's rules set the access. If the authorization server is Keycloak, always set `scope`.